The `configs` option of the beta browser toolset in Anthropic's Python SDK turns on the gated members `javascript_exec` and `file_upload`. Here `MyBrowser` is your driver subclass implementing both, `make_confirm()` is your factory returning an approval callable, and `url_policy` is your check on `navigate` URLs. Uploads additionally need a `file_policy`. TypeScript names the options `configs`, `confirm`, `urlPolicy` and `filePolicy`.

```python
from anthropic.tools.browser import BetaLocalFilePolicy

browser = MyBrowser(
    backend,
    configs={"javascript_exec": {"enabled": True}, "file_upload": {"enabled": True}},
    confirm=make_confirm(),
    url_policy=url_policy,
    file_policy=BetaLocalFilePolicy(
        upload_roots=["/task/uploads"],
        download_dir="/task/downloads",
        expose_download_paths=False,
    ),
)
```